# The clean-data-xls Skill: Purpose and Structure

Anthropic's GitHub repository anthropics/financial-services, titled Claude for Financial Services, bundles skills, slash commands and data connectors into vertical plugins, one for each area of financial services. The financial-analysis vertical plugin contains a skill named clean-data-xls, a set of written instructions that tells Claude how to tidy messy spreadsheet data. Its description names six jobs: trimming whitespace, fixing inconsistent casing, converting numbers stored as text, standardizing dates, removing duplicates and flagging mixed-type columns.

The work is arranged in four steps. Claude is to scope the data first, then detect issues, then propose fixes, and only then apply them.

Scoping settles which cells are in play. When the user supplies a range, such as `A1:F200`, the skill directs Claude to use that range. When no range is given, the full used range of the active sheet becomes the target. Within that area Claude is to profile every column, which means detecting the column's dominant type (text, number or date) and identifying outliers.

Detection, the second step, runs through a checklist of nine kinds of issue:

1. Whitespace
2. Casing
3. Number-as-text
4. Dates
5. Duplicates
6. Blanks
7. Mixed types
8. Encoding
9. Errors

The checklist is longer than the list of six jobs in the description. Blanks, encoding problems and error values appear among the things to look for even though the description does not name them. The first two steps examine the data, the third sets out the proposed fixes, and changes are made in the fourth.